**Q: My TypeScript Agent SDK app shows Claude's file searches in a sidebar, and when the list gets cut off I'd love to say "showing 50 of however many". Is the real number available?**

Yes, with one caveat. The `Glob` tool's `GlobOutput` has an optional `totalMatches` field that reports the number of matching files before truncation. Read it together with `countIsComplete`. When `countIsComplete` is false, the underlying search truncated its own output, so `totalMatches` is only a lower bound and your label should say "at least". Both fields require Claude Code v2.1.191 or later.

```typescript
function totalLabel(out: { totalMatches?: number; countIsComplete?: boolean }) {
  if (out.totalMatches === undefined) return undefined;
  return out.countIsComplete === false
    ? `at least ${out.totalMatches}`
    : `${out.totalMatches}`;
}
```